**Reading an errors sidecar after several resumes of a Claude app eval**

An analyst opens the output of an eval for a Claude-powered app after the run was resumed twice. Case `invoice-07`, rep 0 (its first repetition), has two lines in `errors.jsonl` and one successful row in `results.jsonl`. This looks contradictory, but it is the expected result.

The errors sidecar holds attempts that failed before producing a scorable output, and across resumes it is only ever appended to. Each failed attempt of a `(case, rep)` contributes its own line, so two lines mean two failed attempts. The later success in `results.jsonl` supersedes both of them, and nothing needs to be deleted.

One of the two lines carries `model` and `usage`, and the other does not. Those fields are present when the call completed, as when the grader crashed after the app had answered. For spend accounting the analyst adds that `usage` to the total. Superseding an error row does not refund the call: it was billed, so it is spend.

Every failed attempt also names one of four failure classes: refusal, harness-or-serving error, timeout or genuine failure. The class is recorded because a zero in the score column gives no hint of its cause, and different causes call for different handling.

A refused case, `invoice-12`, is absent from the sidecar. A refusal is a graded outcome, so its class sits in `grade` or in the `meta` of its row. Harness failures take the opposite route and stay out of the `(case, rep)` slot in `results.jsonl`, since a row there would keep resume from ever re-running them.